A yoga studio manager asks her new assistant to prepare next week's social posts with Claude, but she wants to read every one before followers see it. Her worry is that something will go live while she is teaching.

The Buffer plugin in the Claude Marketplace gives Claude three ways to send a post out: add it to the user's Buffer queue, set a specific publishing time, or publish right away. Scheduled posts publish automatically, so scheduling alone does not create a review step. To get one, the assistant has to ask Claude to save the posts as drafts. With drafts, nothing publishes until the user approves it in Buffer. The manager's instruction to her assistant is therefore simple: tell Claude to save next week's posts as drafts, and she will approve them in Buffer.